**"Share" in Claude smart reports**

"Share" gives individual users in your organization access to a smart report, the analysis of team usage available on Claude Enterprise plans. Click "Share" and add the people who should see the report. The report then opens only through the sharing link. That link works for two sets of people: those the report is shared with, and admins who can already view reports.